Priya maintains a small internal tool alone and only needs it on a newer framework release. Cataloguing every business rule looks like too much for that, and she wonders which steps she can drop.

With the code-modernization plugin for Claude Code, a version move keeps the existing code, so it can skip `extract-rules` (which turns business rules into testable cards) and `review` (where a person confirms them). The sequence `preflight`, `assess`, `uplift`, `verify` is a complete path. For a large system, `map` and `brief` add the order of units and an approved phased plan.

One check may redirect her. The delta catalog lists what the newer version breaks that her code actually uses. If it shows that an "uplift" would rewrite most of the code, the command says so and points to `transform`, the module-by-module rewrite.